An e-learning company generates long course handbooks overnight. Its developer currently asks Claude Haiku 4.5 for one chapter at a time and glues the pieces together, because the model's output stops at 64K tokens on the synchronous Messages API.

For longer single outputs, the Message Batches API has a beta option. The `output-300k-2026-03-24` beta header allows up to 300k output tokens on these models: Claude Opus 5.5, Claude Opus 5, Claude Sonnet 5.5, Claude Sonnet 5, Claude Haiku 5.5, Claude Opus 4.8, Claude Opus 4.7, Claude Opus 4.6 and Claude Sonnet 4.6.

Claude Haiku 4.5 is absent from that list. To use the higher limit, he would switch to a listed model such as Claude Haiku 5.5, submit the handbooks through the Message Batches API, and send the beta header.